**Briefing: oversight records in the Claude Code Migration Kit's rulebook**

*For the human running a migration with the kit's `templates/RULEBOOK.md` template (repository anthropics/code-migration-kit-with-claude-code).*

The last two sections of the rulebook template define records that let people check a migration, one for individual files and one for the process.

**File level.** Section 6, "Per-file obligations," requires the final line of each translated file to be a status trailer:

```
// PORT STATUS: confidence=[high|medium|low] todos=[N]
```

`TODO(port):` is one of the template's greppable markers for deferred decisions. Reviewers count those markers in the file and check the trailer against that count. A trailer reporting fewer than the file really contains is a finding.

**Process level.** Section 7 is the deviation log. Any departure from the documented process takes one line in it, and the template lists skipped passes, waived checks and untriggered defaults. A line consists of an ID in the `DEV-001` style, a date, what was skipped or waived, and who sanctioned it. The template supplies this table with a placeholder row:

| ID | Date | Deviation | Sanctioned by |
|---|---|---|---|
| DEV-001 | [date] | [e.g., Step 3 per-file review pass skipped — budget] | [who] |

**Your responsibility.** Log entries are written at gates, either by you as the human or with your sign-off. The template states the principle in one sentence: "A deviation nobody logged is a deviation nobody approved." For a model entry, it points to the review pass that was skipped in Run 1.